`CLAUDE.md`, the contributor guide in the anthropics/anthropic-sdk-typescript repository, says that pull requests target the repository's default branch. In the public repository that branch is `main`. Elsewhere, contributors should not assume its name, and this command shows it:

```sh
gh repo view --json defaultBranchRef
```

The guide also asks contributors to rebase onto the current base before they ask for review, because a stale base shows up as unrelated changed files.